**Why Claude Code telemetry still goes through the gateway relay**

Telemetry that keeps arriving through the Claude apps gateway relay despite a configured collector endpoint has possibly failed one of Claude Code's checks. One cause is defining `OTEL_EXPORTER_OTLP_ENDPOINT` through an MDM profile or a local `managed-settings.json`, since only a value from a gateway managed policy enables direct export. Clients older than v2.1.265 also stay on the relay. Another cause is a setting present in any settings source, whether the admin or the developer put it there: `otelHeadersHelper`.